# Policy review: a developer-only role for Claude Platform on AWS

An engineer submits an AWS IAM policy meant to let a team sign in to the Claude Console for Claude Platform on AWS as Developer only. This summary lists its two Allow statements:

| Statement | Action allowed | Condition |
| --- | --- | --- |
| A | `aws-external-anthropic:AssumeConsole` | `aws-external-anthropic:Capability` is `developer` |
| B | `aws-external-anthropic:*` | None |

**Statement A is correct.** Console sign-in is federated through IAM. A person assumes a role with `AssumeConsole`, opens the Claude Platform on AWS page in the AWS Console, picks **Admin** or **Developer**, and clicks **Sign in**. AWS issues a JWT and redirects to `platform.claude.com`, and the first sign-in provisions the user just-in-time. The `Capability` condition, which takes `admin` or `developer`, limits that pick.

**Statement B undoes the restriction.** Its wildcard also allows `AssumeConsole`, with no condition, so both roles become selectable. `AssumeConsole` must be allowed only in a statement that carries the `Capability` condition. Replace the wildcard with the actions that the team needs.

**The difference matters.** Developer has read access to usage, cost, and rate limit information, while Admin reaches all available pages and settings.

**The role alone doesn't settle resource access.** On pages such as **Workspaces**, **Agents**, and **Credential vaults**, the principal's IAM policies determine what either role can see and manage. The primary IAM resource is the workspace, which policies grant or deny by ARN in the form `arn:aws:aws-external-anthropic:{region}:{account-id}:workspace/{workspace-id}`. The last segment is the ID that the team sends in the `anthropic-workspace-id` header:

```text
arn:aws:aws-external-anthropic:us-west-2:123456789012:workspace/wrkspc_01AbCdEf23GhIj
```